AWS's EFS setup guide does more than walk through the initial setup of Enterprise Frontier Safeguards (EFS) on Amazon Bedrock. It is also the reference for three further topics on that platform: storage, keys, and Safety Cases. Anthropic's EFS guide has other pages, but they describe the Claude Console, which is not where the Bedrock beta is set up. The AWS guide is at https://docs.aws.amazon.com/bedrock/latest/userguide/anthropic-efs-enterprise-data-controls.html.